**`mount_path` rules for S3 resources (Claude Managed Agents on Amazon Bedrock, beta)**

`mount_path` says where an `s3_mount` folder or an `s3_object` file appears in the session's sandbox. It must be under `/mnt/` and use only letters, digits, `.`, `_`, `-` and `/`, with no empty, "." or ".." segment and no trailing `/`. The limit is 1024 characters, with 255 per segment (the text between two `/`, or after the last). An `s3_mount` cannot use `/mnt/workspace` or anything under it. An `s3_object` path includes the file name and may be under `/mnt/workspace`, but cannot be `/mnt/workspace` itself.